`_request_id` in the Anthropic Python SDK has to be read on the top-level object that a method returns. Reading it on a nested object, or on a message built from a stream, raises `AttributeError`. Inside a `with client.messages.stream(...) as stream` block, the request ID is available as `stream.request_id` instead.

```python
from anthropic import Anthropic

client = Anthropic()
with client.messages.stream(
    max_tokens=1024,
    messages=[{"role": "user", "content": "Say hello there!"}],
    model="claude-opus-5-6",
) as stream:
    print(stream.request_id)
```